A mechanical engineer turned founder has a stack of long industry reports and no clear idea how large his market is or who would sign the purchase order.

For the reading, Anthropic's Founder's Playbook says Claude Cowork can extract relevant information and figures from dense industry reports, analyst filings, and market research documents. Those synthesized inputs then serve as context for Claude's analysis.

The guide's Idea-stage exercise has three parts. First, build TAM/SAM/SOM market-size models (total addressable, serviceable addressable, and serviceable obtainable market) from publicly available data and pressure-test their assumptions. Second, identify whether the market is expanding, consolidating, or mature, because that context influences timing and differentiation. Third, map the buyer landscape: who holds budget, who influences decisions, and whether those are the same person.